**Saving a resume point when callbacks arrive jumbled**

Nadia, a backend developer, noticed that callbacks to her order-tracking service arrive out of order. Afraid of saving a position that jumps past something not yet received, she started holding deliveries in a queue before writing down where to resume.

Saving the position does not require that queue. Her service uses webhook mode of the MCP (Model Context Protocol) Events extension, SEP-3415 (created 2026-10-05, status Final), where the server POSTs signed events to a callback URL and retries each one independently. The resume point is the `cursor`, an opaque server-defined string. Each webhook payload carries a safe-watermark cursor, one that is never ahead of unacknowledged events, so it is safe to persist regardless of arrival order.

The watermark does not sort events; for ordering, Nadia uses `timestamp`. If an event type lacks replay and sends `cursor: null`, she MUST NOT persist or replay from it.